**Q: I added a REVIEW.md on my feature branch so that `/code-review` in Claude Code picks up my rules for this change. It reads the file from whatever branch I'm on, right?**

Not according to the Claude Code changelog. Version 2.1.333 added REVIEW.md support to the `/code-review` command, and the file that local reviews follow is the REVIEW.md at the root of the repository on its default branch. Two conditions are stated there: the file sits at the repository root, and it is the copy on the default branch. A REVIEW.md that exists only on a feature branch does not meet the second condition, so the file needs to reach the default branch for local reviews to follow it.